# Onboarding memo: what our back end does for "Sign in with Claude"

Welcome to the login team. Start with the status of the feature: Anthropic provides signing in with Claude as a Beta Service. It is prerelease software, covered by our agreement with Anthropic, such as the Commercial Terms of Service, together with the Service Specific Terms. It might not be suitable for production use, and its endpoints, parameters, and behavior can change during the beta.

You won't find an SDK method for any of this. No SDK covers `auth.claude.com`, so the calls are plain HTTP. In Python, `httpx` and `authlib` do the job.

Each click on the button makes the back end run five steps:

1. Send the browser a 302 to `https://auth.claude.com/oauth/authorize` with a code challenge for PKCE (Proof Key for Code Exchange). The user signs in to Claude there and approves the app.
2. When the browser delivers the callback, check its `state` and `iss` parameters.
3. Send the returned code and the PKCE code verifier to `auth.claude.com`, which answers with the ID token.
4. Validate that ID token.
5. Create the account, or link it.

Step 1 has three variations that you should recognize in a ticket:

- A pushed authorization request keeps the URL's values out of the browser, at the cost of one more request from the back end.
- Asking for a refresh token is the choice when a new ID token is needed later.
- A form replaces the link as the starting point when someone already logged in to our product is adding Claude as a login.